`role:` determines which class `Anthropic::MessageParam.new` returns in v2 of the Claude API Ruby SDK (API version `2026-10-21`). Omitting it, or giving anything besides the user, assistant, or system role, raises an `ArgumentError`. The method accepts keywords only, so a hash is passed as `MessageParam.new(**hash)`. The role class can also be built directly, with no `role:` at all:

```ruby
Anthropic::MessageParam.new(role: :user, content: "Hello, Claude")
Anthropic::UserMessageParam.new(content: "Hello, Claude")
```